To judge whether Claude's security conclusions are accurate, Anthropic's analysts can audit any investigation and see precisely what Claude looked at and the route it took to its conclusions. The record that makes this possible is the investigation transcript, and according to Anthropic one is available for every investigation. The transcripts come from CLUE, or Claude Looks Up Evidence, the detection and response platform run by Anthropic's Detection Platform Engineering team.